**Setting up definition lookups for a TypeScript project**

Mei is a front-end developer who runs Claude Code in a terminal. She has been pasting file paths into her prompts so that Claude doesn't have to search her large TypeScript project for component definitions.

The TypeScript code intelligence plugin removes that chore by connecting Claude to a language server, which lets it jump to definitions and find references. To install it, Mei starts Claude Code by running `claude`, then types this at the Claude Code prompt rather than in her shell:

```shell
/plugin install typescript-lsp@claude-plugins-official
```

Her colleague who doesn't work in the terminal can install code intelligence plugins in the VS Code extension or the desktop app instead. In each case the TypeScript language server binary has to be on the machine, and installing from the official marketplace needs network access to GitHub.